A data engineer manages several MCP servers, the servers that Claude Code connects to through the Model Context Protocol. She had memorized which number picked which action on a server's page. After updating, the numbers are gone from the menu and she is unsure how to choose.

Claude Code 2.1.327 (November 17, 2026) reworked the server pages in `/mcp`. Local, remote and agent servers received one shared layout, and menus end in Back. Actions stopped being numbered outside screen reader mode.

To act on a server, she runs `/mcp`, opens that server's page, moves to the action with the arrow keys and presses Enter. Back is the last entry in the menu. Screen reader mode was the exception: the removal of numbers applied only outside it.